A revised version of a Claude-powered email sorter was tested overnight. Its folder holds transcripts and notes, but the grading script printed scores only to the terminal, and the comparison report has nothing for that version.

The missing piece is `results.jsonl`. The report builder in the claude-api skill's eval workflow (`/claude-api build-eval`) needs this file in every variant directory, where a variant is one tested version of the app, such as `baseline` or `v1`. It supplies per-case scores, performance metrics and tags, and a variant without it has no data.

The fix is to have the runner write one JSON object per case, including `prompt_id`, `prompt`, `tags`, `stop_reason`, `status`, `grade` and side-channel metrics such as `latency_s`. Attempts that failed before producing a scorable output go in `errors.jsonl` instead, never in `results.jsonl`.